`sandbox.autoAllowBashIfSandboxed` is a Claude Code setting whose default is `true`. At that default, sandboxed Bash commands run without a prompt, apart from the exceptions documented for auto-allow mode, so for those commands the sandbox is the control. The HIPAA settings example README in the anthropics/claude-code repository says to set the key to `false` if the organization's policy requires a person to approve each command:

```json
{
  "sandbox": {
    "autoAllowBashIfSandboxed": false
  }
}
```